The Unity Video SDK skill of the partner-built Zoom plugin for Claude, in Anthropic's knowledge-work-plugins repository, names three prerequisites for using the Zoom Video SDK in Unity:

- A Unity project with the packaged `ZoomVideoSDK.unitypackage`.
- A backend token endpoint, since the backend generates the short-lived Video SDK token.
- Platform-specific permissions for the microphone and camera on the target builds.

The permissions depend on the platform that each build targets.